`inference.api` (`CMA_INFERENCE__API`) selects the Amazon Bedrock API that carries the model calls of a self-hosted Claude Managed Agents server. It applies only to the `bedrock` provider. The default value is `invoke_model`. The other value, `messages`, is the Claude in Amazon Bedrock (`bedrock-mantle`) endpoint. Choosing `messages` changes what the server's AWS role needs: `bedrock-mantle:CreateInference` takes the place of `bedrock:InvokeModel` and `bedrock:InvokeModelWithResponseStream`.